# Glossary: terms used with strict tool use on the Claude API

**Strict tool use.** A Claude API feature that enforces JSON Schema compliance on the inputs Claude produces for a tool. It fits four kinds of work: parameter validation, agentic workflows, function calls that must be type-safe, and complex tools whose properties are nested.

**Tool definition.** The object in a request's `tools` list that describes one tool. The entry `"strict": true` (written `"strict": True` in the Python SDK) goes at the top level of this object, next to `name`, `description` and `input_schema`.

**`input_schema`.** The JSON Schema that describes a tool's parameters. For a strict tool it follows the standard JSON Schema format, though some limitations apply and only part of the standard is supported.

**`tool_use` block.** The piece of response content in which Claude calls a tool. Its `input` field holds the validated arguments, reached in Python at `response.content[x].input`. A `claude-opus-5-6` request with a strict `get_weather` tool returns a block like this one:

```json
{"type": "tool_use", "name": "get_weather", "input": {"location": "San Francisco, CA"}}
```

**Stop reason.** The value that tells why a response ended. The schema guarantee for a strict tool applies when this value is `tool_use`.

**ZDR.** Zero data retention. Strict tool use is eligible on a qualified basis, with restrictions for Covered Models. Neither the prompts nor Claude's outputs are stored. What does get cached is the JSON schema alone, for a period of up to 24 hours counted from its most recent use.